**Parsing the two kinds of Bundle attachment**

Code that handles the attachments of a Claude Tag Bundle (a named set of access) must branch on two shapes. When `type` is `slack_workspace`, the item names its workspace in `slack_workspace_id`; when it is `slack_channel`, the ID is in `slack_channel_id`. Both shapes include `created_at` and an `id` prefixed `btgt_`. Items sit in a `data` array next to `next_page`, because results are paginated. This is the Bundle targets response of the Claude Tag API, a beta that only Claude Enterprise organizations can use.